SEP-2133 defined the Model Context Protocol (MCP) extension lifecycle before SEP-3392 (created 2026-09-25) updated it. It recognized two kinds of extension. An experimental extension lived in an `experimental-ext-` repository and carried no stability promise. An official extension lived in an `ext-` repository and had graduated through an Extensions Track SEP. SEP-2133 had no notion of maturity, which SEP-3392 added through its Experimental, Beta and Stable stages.